Rosa runs a small translation bureau and has just opened the Claude app for the first time. Beside the send button she finds a menu with four names in it, and she wonders whether they are four different products or four versions of the same thing.

They are the four Claude models. The model menu lists them in this order: Fable, Opus, Sonnet and Haiku. The models differ in three ways: how capable they are, how fast they answer, and how much of the account's usage limit they consume. The usage limit is counted in tokens, the small units of text Claude processes. Rosa picks a model from that menu for the work at hand. Which of the four she can use depends on her Claude plan, and in a workplace an admin can also set which models appear.